Omar leads paid media for a chain of gyms. Reading reports is only half his week; the rest goes to running campaigns, social accounts and the people on his team. He wants to know whether a marketing plugin for Claude is built only for reading numbers or also for managing things.

The Claude marketplace listing for Supermetrics Marketing Analytics describes it as a way to analyze and also manage ad campaigns and social media. Six of its tools have names that begin with "manage":

- `manage_campaign`
- `manage_social_media`
- `manage_dashboards`
- `manage_business_context`
- `manage_audits_and_monitors`
- `manage_user_and_team`

For Omar, the names covering campaigns, social media, and users and teams line up with the parts of his job that go beyond reporting. He can add the plugin with the listing's "Add to Claude" button.